**Two namespaces and two awaits: a minimal C# Bedrock call**

Asking Claude Opus 4.6 a question on Amazon Bedrock from C# takes one awaited call for credentials and one for the reply. Import `Anthropic.Bedrock` and `Anthropic.Models.Messages` first. Stay on the last major SDK version before API version `2026-10-21`, since sending that version to Claude Opus 4.6 on Bedrock can return a 400 error.

```csharp
using Anthropic.Bedrock;
using Anthropic.Models.Messages;

AnthropicBedrockClient client = new(
    await AnthropicBedrockCredentialsHelper.FromEnv()
    ?? throw new InvalidOperationException("AWS credentials not configured.")
);

var response = await client.Messages.Create(new MessageCreateParams
{
    Model = "global.anthropic.claude-opus-4-6-v1",
    MaxTokens = 256,
    Messages = [new() { Role = Role.User, Content = "Name three prime numbers." }],
});
```

The credentials come from `AnthropicBedrockCredentialsHelper.FromEnv()`, and the class that uses them is `AnthropicBedrockClient`.